A Claude Code self-hosted runner on version 2.1.267 prints a warning whenever a session still clones through the legacy git proxy, one warning per such session. At registration, the server is also told about the option behind this. Both behaviors come from a change that release made to the runner's `--use-anthropic-git-proxy` option.